**My state machine expects `external_key.failed` and `external_key.recovered` to alternate, and it throws otherwise. Safe assumption?**

No, drop that check. With Claude API organization webhooks (beta), you can miss either of the two events for a customer-managed encryption key, so the sequence can have gaps. Your handler might see `external_key.failed` twice in a row, or an `external_key.recovered` that had no `external_key.failed` before it.

Treat each event as a prompt to look at the key's current state. Return `2xx`, call `POST /v1/organizations/external_keys/{external_key_id}/validate` with the event's `data.id`, and act on the `status` you get back. That response procedure is the same for both events.